A backend developer opens the configuration of a demo that runs agent sessions on his own server. He expects a description of the sandbox and wonders how a session actually reaches his machine.

In the Claude Managed Agents poller demos, in `managed-agents/self-hosted-sandboxes` of Anthropic's `claude-quickstarts` repository, a self-hosted environment is a work queue rather than a sandbox template. The file `environments/self-hosted.yaml` declares it:

```yaml
config: {type: self_hosted}
```

A process on his host polls that queue, using a credential called the environment key. Each session it claims then runs in its own short-lived sandbox. All four poller demos share this shape and differ in the sandbox: `docker/` and `docker-memory/` use plain Docker containers on the host, `archil/` uses Archil persistent sandboxes with a shared disk, and `openshell/` uses NVIDIA OpenShell sandboxes governed by a policy file.